**Q: Checking my understanding of subagents in the Managed Agents Sessions API: inline agents aren't saved, while predefined agents are saved ones. Correct?**

Yes, that is right. Both appear on `BetaManagedAgentsSessionMultiagentSubagentsEnabled`, the object with `type: "enabled"` that the Claude Managed Agents beta Sessions API uses when an agent can spawn session threads.

Its `inline_agents` field, a `BetaManagedAgentsMultiagentInlineAgents` value, says whether the agent can define inline agents when it spawns session threads. Agents defined that way are not saved.

Its `predefined_agents` field is an array of `BetaManagedAgentsSessionThreadAgent`. The array holds the full `agent` definitions of the saved agents that this agent can spawn as session threads.